**I run the infrastructure for our MCP tunnel in Claude Enterprise, but I'm not the person in charge of our Claude organization. Who do I go to about revoking a CA, and is there anything I should do first?**

Take the request to an Owner or the Primary Owner. Your part comes before that: print the fingerprint of the certificate authority (CA) on every install of the tunnel stack, so you know which CA each one uses. The fingerprint is 64 hexadecimal characters that identify a CA under **Certificates** on the tunnel's page.

Skipping an install is risky, because requests fail immediately on any install whose CA is revoked, until an Owner adds it again or you replace it. If you're on a release before 3.0.0, your Anthropic account team provides the fingerprint, and nothing should be revoked until then.